Cloning and pushing from a self-hosted Claude Managed Agents session depend on two lists that you edit and then apply. The permission carries a risk: an agent can force push to any branch you permit and erase its history, and only your Git host can stop that, so important branches need protection on the host. The lists sit in the YAML settings file as `git.allowed_hostnames` for hosts and `git.allowed_push_refs` for pushable branches:

```yaml
git:
  allowed_hostnames:
    - github.com
  allowed_push_refs:
    - refs/heads/agent/
```